**Page limits for science lessons in `k12-lesson-differentiation`**

The `k12-lesson-differentiation` skill, published in Anthropic's GitHub repository anthropics/k12-teacher-skills, adapts an existing lesson into below, at and above proficiency-level versions. For science lessons, it specifies that the teacher document is an integrated differentiated lesson plan, a single document that covers all tiers and is organized by lesson phase. That plan has a maximum of 5 pages. The student worksheets have their own cap, a maximum of 2 pages each.